**Q: I need Crossbeam data in another system and can't tell whether to use the API, webhooks or something else. Does the Crossbeam Skills plugin for Claude help with that choice?**

Yes, the `crossbeam-api-guide` skill in the Crossbeam Skills plugin exists for this decision. Its Claude marketplace listing says it routes any "how do I get Crossbeam data into X" question to the right access method. It chooses among four options: the REST API, Webhooks/Signals, the MCP server and the in-app AI Chat. After picking a method, the skill points you to the exact docs and scopes that apply.